**Decision Guide: Is AI Fluency for Scientists (Beta) the Right Course?**

*Does your field match?* This Claude Academy course is built for working scientists in the life sciences, whether their work is at the bench, computational or clinical. It assumes no experience with AI.

*Do you have the time?* There are 40 lessons totaling about 3 hours. A lesson runs 2 to 7 minutes, and most are hands-on exercises in Claude.

*Do you need a credential?* The course awards no completion badge.

*Are these the abilities you want?* The course teaches three. You learn to get help analyzing sensitive data without sharing the data. You learn to request answers you can check, with the code, assumptions and sources shown. You also learn to hand off an entire workflow and test whether the result deserves trust.

*Would you use what it produces?* Learners build a workspace in which Claude already knows their research, so they stop explaining it. They build an agent that finds new papers in their field and reports every week. They also build a five-task benchmark that reveals whether a new model is better at their own work.

*Do you have repeated work to hand over?* One exercise has you scope a skill, which is a set of written instructions that Claude opens when a job matches it. Jobs you repeat most often are good candidates. A skill does not have to capture a long process: one step is enough, and several steps that belong together also work.